**I already have an environment that wasn't made with Terraform. I assume I can bring it under the Anthropic provider without recreating it?**

You can. The `anthropic_beta_environment` resource of the Anthropic Terraform provider supports import, and the `terraform import` command can be used for it. The command takes the resource address and the environment's identifier:

```shell
terraform import anthropic_beta_environment.example_beta_environment '<environment_id>'
```

Here `example_beta_environment` is the resource name from Anthropic's example, so substitute the name of your own resource. Replace `<environment_id>` with the identifier of the existing environment. Environment identifiers look like 'env_...', and the resource exposes the identifier as its read-only `id` attribute.